**Q: Does a "Generated at" line really matter? It's one short line at the top of a long Claude API system prompt, and the block carries a cache marker.**

It matters. Suppose the request looks like this:

```json
"system": [
  {"type": "text", "text": "Generated at <timestamp>. <long fixed instructions>", "cache_control": {"type": "ephemeral"}}
]
```

Claude prompt caching matches on the prefix, meaning the rendered prompt read from its start. The interpolated timestamp differs between requests, so everything after it is uncacheable, whatever `cache_control` markers you have set. The line's short length is irrelevant; its position causes the damage. Stable content has to physically come before volatile content in the rendered prompt, so remove the timestamp or move it to the very end.